A café owner phones her accountant with a worry: the shop feels busy, yet the bank balance keeps shrinking. The accountant, Priya, wants an explanation grounded in this café's actual numbers. The Intuit Accountant Suite connector is suited to that kind of advisory question, because it brings the firm's QuickBooks client books into Claude. Its marketplace listing puts it this way: "Ask what's driving a client's cash or margins and get the answer right from their books." Priya can turn to the café in her Claude conversation and ask, "What's driving this client's cash?" A similar question about margins works for a client whose sales are steady while profit slips. In both cases the answer is drawn from that client's own books, and the listing presents this as a way to reach advisory work sooner.